**Why does `before_id` work in one of my chat list scripts and not the other?**

*Same endpoint, same key, Claude Enterprise org. The only difference is that one script names users.*

Naming users is the difference that matters, because the Compliance API chat list behaves as two forms.

Without `user_ids[]`, you get the default organization-wide form. It covers every chat your key covers and sorts by `created_at` or `updated_at`. Paging goes forward only with `after_id`, so `before_id` is unsupported, and there is no `project_ids[]` filter.

With 1–10 `user_ids[]` values, you get the user-filtered form. Sorting is fixed to `created_at`, both `after_id` and `before_id` work, and `project_ids[]` is accepted. Your script that names users is on this form, which explains the backward paging.